# Questions and answers: what Claude for Manufacturing hands over

The answers below come from the rules in `shared/artifact-style.md`, the artifact style guide of the Claude for Manufacturing plugin.

**Can a skill post its report to Teams?**
No. The guide states that Teams has no write path at all. More broadly, Microsoft 365 is read-only by default, and write access is an admin opt-in. Skills are therefore barred from assuming they can post a message or write a file back into M365.

**Who files the finished work?**
The user does. Deliverables are produced in the conversation, and the user opens, reads, and saves or forwards them. The only exception is the pair of live dashboards, Operations and the Quality Register.

**Is every deliverable an HTML page?**
Only one of the three output kinds is. Reports, dashboards and ranked analyses become HTML artifacts in the house look, the plugin's shared visual style, because they are read at a glance and referred back to. Datasets arrive as XLSX workbooks with one tab per entity, suited to filtering, pivoting and checking. Controlled documents use the plant's own template.

**Which documents count as controlled?**
The guide lists the NCR (nonconformance report), the 8D, the quote, the supplier RFQ package and the trade study memo.

**Why not give those the house look too?**
Their shape is specific to the plant or the customer, and the `onboarding` skill captures it. The guide points to a quality manager's 8D, which goes to a customer against a contractual format. In the guide's words, "House styling it would be wrong, not nicer."